**Choosing an MCP Registry endpoint by task**

To fetch the newest release of one server from the MCP Registry, which is in preview, put `latest` in the version position of `GET /v0.1/servers/{serverName}/versions/{version}`; the same route returns a specific version when given one. Seeing every version a server has is the job of `GET /v0.1/servers/{serverName}/versions`. Collecting the full list of servers, as an aggregator (a downstream consumer of the registry) usually does when scraping, calls for `GET /v0.1/servers`. These three routes make up the MCP Registry REST API.